A missing colon that stops a Python file from parsing is one kind of bug, and code that runs but follows the wrong logic is another. Working code can also need attention when its structure is poor, it is hard to read or it performs badly. A supported model such as claude-sonnet-5-6 can find and fix both kinds of bug, and can refactor with targeted edits, once a Messages API request includes the text editor tool, named `str_replace_based_edit_tool`.